The description is a required metadata field in skill.md, the core file of a custom Claude skill, and Claude uses it to decide when to invoke the skill. For that reason it should be clear and specific about when the skill applies. The field allows up to 1,024 characters. An example:

```
description: Apply Acme Corp brand guidelines to all presentations and documents
```

Skills need code execution enabled and are available on Free, Pro, Max, Ultra, Team and Enterprise plans.